The IT department at a furniture manufacturer received a ticket it could not resolve. An engineer's supplier quote agent had logged status 403 with this text, so she forwarded it:

```
Access restricted by network policy. Contact IT Administrator.
```

The request was a Claude API call made by code in a `limited` cloud sandbox on Claude Managed Agents, which is in beta under the header `managed-agents-2026-04-01`. The Claude API returns this message for the remaining restricted calls that fail with 403, those without a more specific vault or memory message.

The engineer's fix is to move that call out of the sandbox. Adding hostnames to `allowed_hosts` does not resolve it, as the error originates in the Claude API. She should not switch to `unrestricted` networking, under which anything in the sandbox can leave it. A 403 that names a blocked host is a different error.